**`forceLoginGatewayUrl`, `forceLoginMethod` and `parentSettingsBehavior`**

`forceLoginMethod`, `forceLoginGatewayUrl` and the `parentSettingsBehavior: "merge"` opt-in are part of the managed settings snippet that connects Claude Code on developer machines to Claude apps gateway. Administrators deploy the full snippet to each device through MDM (mobile device management). This is the last step of the AWS deployment example, and it can't be skipped: the gateway may already be running, but developers can't reach it from `/login` until the gateway URL is on their machines.